Only three kinds of host receive the credential of a Google Cloud identity connected through Claude Tag's federated agent access: `googleapis.com` itself, any subdomain of it such as `storage.googleapis.com`, and subdomains of `clients6.google.com`. If Claude attempts to use that credential on a host outside Google's service, the request is stopped with HTTP 403. The reason Claude reports in the thread reads "request blocked: this Google credential only works for requests to Google API hosts".